**Three workspaces: production has a customer-managed key, staging and dev are untouched. Why do staging and dev never produce access records?**

Nothing has turned Access Transparency on for them. With Enterprise Frontier Safeguards (EFS) or Enterprise Data Controls (in beta on Claude Platform), this record of Anthropic personnel viewing your data is activated separately for each workspace. Attaching the key activated it for production only.

Staging and dev get no `anthropic_access` events unless Access Transparency is on for your entire organization, or unless each workspace meets a trigger itself. On Claude Platform, the triggers are turning on EFS, attaching a customer-managed key, or turning off Anthropic Human Review. Until then, silence from those two workspaces tells you nothing about whether anyone at Anthropic viewed their data.